`publisherModelConfig.dataSharingEnabledProvider` is the field that names who receives shared data for Claude Opus 5.6 on Claude Models on Google Cloud (Google managed). Setting it is the final step of turning on data sharing, which gives Anthropic access to prompts and responses. Send a `setPublisherModelConfig` request for `claude-opus-5-6` in each location you use, such as `global` or `us`, with these values:

| Field | Value |
| --- | --- |
| `publisherModelConfig.dataSharingEnabledProvider` | `ANTHROPIC` |
| `updateMask` | `dataSharingEnabledProvider` |

Leaving out `updateMask` causes the request to replace your other settings for the model, such as logging.